Each morning at six, a ski conditions site fires off hundreds of resort bulletins at once through Claude Models on Google Cloud (Google managed). Every request shares one JSON output schema, so the developer is puzzled by the 529 errors that arrive before Claude has run.

Structured outputs compile the schema ahead of the model's run. That step can fail with a 429 `rate_limit_error` or a 529 `overloaded_error`; on this platform and on Amazon Bedrock, used-up compile time returns a 529 as well. Three groups of requests are more exposed to these errors, even with a single schema:

* Requests on Claude Models on Google Cloud (Google managed) or Amazon Bedrock
* Requests from an organization with HIPAA readiness enabled
* Requests in a workspace with a customer-managed encryption key

The ski site falls in the first group, so it should send its bulletins more slowly, through a queue that spaces them out.